An immigration clinic student has a client who keeps calling to ask where her case really stands. A one-line note that a filing went in won't answer her, because she needs a real account of the matter's progress. The student wonders which tool in the clinic's plugin handles this kind of message.

In the legal-clinic plugin (Claude for Law School Clinics) of Anthropic's claude-for-legal repository, substantive client status updates belong to the skill in `skills/status/`, run in its client-facing mode:

```
/status client
```

This job once belonged to `plain-language-letters`, which is now deprecated. The v2 rebuild split that skill, sending substantive updates to `/status client` and routine correspondence to `/client-letter [type]`. The student receives a draft to reason through, and a supervising attorney reviews it under the supervision model that the professor set at setup.